An organization's library is where a developer looks for something to attach to an agent during visual configuration, and the choice is not limited to what Anthropic supplies. Custom skills can be attached just as Anthropic skills can. The place to do it is the Skills field in the Claude Console agent builder, the beta interface for Claude Managed Agents.